**Writing the outputs file for a module that another team will use to start Managed Agents sessions. What should it expose?**

Expose up to five values from your Anthropic Terraform provider configuration. Two are mandatory, because a session needs them:

- the agent's `id`
- the `environment_id`

Three are optional, and a session can name them if it uses them:

- the agent's `version`
- the `vault_ids`
- any memory stores to mount as `resources`

The other team passes these to the SDK's method for creating a session, since sessions aren't resources in the provider. As this is a module, also put `source = "anthropics/anthropic"` in its own `required_providers` block, or `terraform init` fails.